`org_cowork_browser_pane_enabled` and `org_cowork_browser_pane_disabled` are Claude Compliance API activity types about the in-app browser in Cowork. The enabled type means Claude may open and use websites in a browser pane during members' Cowork sessions in that organization. The disabled type means Claude can no longer do so. Both can be selected through `activity_types[]` on `GET /v1/compliance/activities`.